**400 error when forcing a tool call on Claude Fable 5.2**

*Why does Claude Fable 5.2 reject my request when I require it to call a specific tool?*

Forced tool use isn't allowed on Claude Fable 5.2 or Claude Mythos 5.2. In the Messages API, the tool choice setting has two working values on these models and two that fail:

```text
{type: "auto"}               supported, the default
{type: "none"}               supported
{type: "any"}                400 error
{type: "tool", name: "..."}  400 error
```

Naming a particular tool uses the last form, which explains your error, and `any` fails because it also forces a call. Change the value to `auto` or `none`. Claude Fable 5.1 has the identical restriction, so code that already ran there needs no tool choice edits.